**Token counting and paused Resumable Messages turns**

The token counting endpoint of the Claude API accepts `resumption`, the field used by the Resumable Messages beta:

```json
"resumption": { "type": "enabled", "token": "Er0BCkYIBxgC..." }
```

Two details matter for a paused turn. The count that comes back includes the incomplete block left by the pause. The resumption token also remains usable after counting, so the turn can still be resumed with it.